How much of a speedup comes from spending more, and how much would be there anyway? A side-by-side view answers this for a Claude API application: the result that requires paying more sits beside the result of the changes that add no dollar cost, taken on their own. Each report also combines seconds with quality and cost. The sixth ground rule of the claude-api skill's `/claude-api latency-optimize` workflow calls for this format.